**Test plan: checking the payload that a Python async tools loop builds (Claude Messages API)**

Async tools let an application answer a slow custom tool call with a running result (a `tool_result` block with `status: "running"`) and send the outcome later. They work on Claude Opus 4.8 and newer models, in a tool loop that you write yourself. The request body is plain data, so it can be tested without a network call. The fixture is a five-message conversation: the task, a `run_tests` call (`toolu_01`), its running result, a call to the wait tool (`toolu_02`), and the closing `user` message.

```python
def check(tools, messages):
    assert {"type": "wait_20261101", "name": "wait"} in tools

    first = messages[2]["content"][0]
    assert first["tool_use_id"] == "toolu_01"
    assert first["status"] == "running"
    assert first["content"] == "Started job 12. The tests are still running."

    last = messages[4]["content"]
    assert [b["tool_use_id"] for b in last] == ["toolu_02", "toolu_01"]
    assert last[1].get("status") != "running"
```

**Check 1: the wait tool is declared.** Its entry has exactly a type and a name, without `description` or `input_schema`.

**Check 2: the first result is running.** The first result is the one in the `user` message right after the call. It alone decides whether the call is async.

**Check 3: the running result explains itself.** `content` can sit beside `status`, and here it tells Claude which job was started.

**Check 4: the last message answers two calls.** One `user` message can hold the reply to `wait` along with the final result of the earlier call. The fixture puts the `wait` reply first and the test outcome second.

**Check 5: nothing was overwritten.** The assertions find `toolu_01` in both `messages[2]` and `messages[4]`. The running result remains in the history after the final one is added, so the same ID has two `tool_result` blocks.